**Q: I run a small shop with no HR person, and I figured the legal worries around resume screening were mostly a big-company problem. Is that wrong?**

According to the fair-screening reference in the hiring-screener skill of Anthropic's small-business plugin, yes. It says screening decisions that turn on age, sex, race, national origin, disability, religion or several state-protected characteristics are unlawful. It also says a small-business owner without an HR department is "exactly the person most exposed and least equipped to defend it." That exposure is one of two reasons the skill tells Claude to score applicants only on the skills, experience and requirements stated in the job post. The plugin's README notes that it does not provide legal or HR advice and that you, and where appropriate a qualified professional, should review its outputs.